After a week on site, a construction project manager returns to three hundred unread emails. He usually skims subject lines and flags by guesswork. He also has the company's shared tenders mailbox open in Outlook and would like both sorted.

Claude for Outlook, an add-in for the Pro, Max, Team, and Enterprise plans, handles the first job. He can ask it to triage his unread inbox, and it sorts messages into three groups: what needs him, what Claude can handle, and what is noise. Triage looks beyond the open email, so it needs a one-time approval to read his mailbox, which in some organizations only an administrator can give.

The tenders mailbox is out of reach. Shared mailboxes and mailboxes opened as a delegate are not supported, and Claude for Outlook searches, triages, and moves mail only in his own mailbox.